The scheduled deployment limit in Claude Managed Agents (beta) is 1,000, and it is counted per organization. A scheduled deployment is the resource, created with the Deployments API, that lets an agent start sessions autonomously on a cron schedule. An organization whose needs exceed the maximum should contact Anthropic support.